A tattoo-studio booking platform wants its "aftercare-bot" workspace limited to four developers. The CTO, an organization admin, asks to be taken off it through Terraform, and the bookkeeper with the billing role asks to be put on.

Neither change goes through. Organization admins and billing members already hold a role in every workspace, and the API rejects adding them to a workspace or removing them from one. The bookkeeper has a role in the new workspace without any Terraform, and the CTO keeps one.

The Anthropic Terraform provider's `anthropic_workspace_member` resource is meant for people whose organization role is something like user or developer, so the configuration declares it for the four developers only. When one of them moves to another project, destroying that person's `anthropic_workspace_member` removes the user from the workspace.